# Design note: showing read-only entries in a Claude Tag domain report

**Context.** We are building a report of the domain entries in our Claude Tag Bundles, using the Claude Tag API (beta, for Claude Enterprise organizations only). Each entry allows or blocks the requests that its `match` object selects, and each carries a Boolean `read_only` field.

**What the field means.** An entry has `read_only` set to `true` when it has a setting that this API can't set. Three examples:

- A condition on the request, which shows up in `match.condition`.
- A priority of its own, which moves the entry in the order of precedence used to decide requests. The API doesn't show that priority.
- A requirement for approval.

**Decision 1: disable edit and delete for these rows.** Reading works, but the API answers an update or delete with `400` and `domain_read_only`.

**Decision 2: have no "needs approval" column.** The API presents an approval-gated entry as a block entry, and it refuses requests the way a block entry does. Nothing in the response separates it from any other read-only block entry, so the report can't fill that column reliably.

**Decision 3: name the column "Not editable by API".** Two other things have similar names and no connection to this field. One is Claude Tag read-only mode. The other is the **Read-only** label in claude.ai, which describes the methods that an entry allows. Administrators who know that label could misread a column titled "Read-only".